**Recovering from `inference_hooks_circuit_breaker_tripped`**

`inference_hooks_circuit_breaker_tripped`, a Claude Compliance API activity type, marks the automatic suspension of Inference hooks inspection after repeated endpoint failures cross a threshold. Inspection turns back on by itself once the organization's endpoint again gives a valid allow or deny answer to Anthropic's test request, at least 3 minutes after the trip. An administrator can also end the tripped state by re-enabling inspection. Two administrator actions cancel automatic recovery: saving the Inference hooks settings after the trip, even with nothing changed, and generating a new signing secret. After either one, inspection stays off until an administrator re-enables it.